**Claude Sonnet 5 in a code-review harness tuned for an earlier model**

Claude Sonnet 5 might initially score lower on recall, the share of real bugs that get reported, when it runs inside a code-review harness that was tuned for an earlier model. The harness is the prompt and pipeline around the model, and it is the likely cause of the drop, rather than a capability regression. Precision, the share of reported findings that are correct, typically rises. Measured recall can fall even though the underlying bug-finding ability of Claude Sonnet 5 has improved.